**Handover note: the catalog importer (Java 17, Anthropic Java SDK)**

The importer sends product descriptions to the Claude API and saves each reply in a database. Here is what the next maintainer should know.

*Credentials.* The host sets `ANTHROPIC_API_KEY` to a Developer API key. Please don't move it to `-Danthropic.apiKey`: other people with accounts on the machine might be able to read the command line. A leftover flag also overrides the variable, because a system property takes precedence over its matching environment variable. A 401 response is what the API returns when the client has no credential at all. If we adopt Workload Identity Federation, `fromEnv()` can find that credential with no key set, or we can pass an issued access token to `authToken()`. A CLI sign-in is another place `fromEnv()` can find one.

*Client construction.*

```java
AnthropicClientAsync client = AnthropicOkHttpClientAsync.builder()
    .fromEnv()
    .completionExecutor(Executors.newCachedThreadPool())
    .build();
```

Our callbacks block on database writes, which is the case `completionExecutor` exists for. It sets the executor that starts async requests, processes responses and runs callbacks such as `thenApply`. The method is available in the latest version of the Java SDK.

*Why a cached pool.* Virtual threads need Java 21 or later, and we run 17. After a move to 21, switch to `Executors.newVirtualThreadPerTaskExecutor()`.

*Ownership.* The pool is an `ExecutorService`, so it is shut down when the client closes. It is created inline so that no other client or component can pick it up.

*Stopping.* Wait until every outstanding call has finished, then close the client. Reversing that order can fail a call with `RejectedExecutionException`.